**Decision guide: which Claude Opus 5.6 migration items apply to your older Opus model?**

Several migration items for Claude Opus 5.6 apply only to Messages API code that runs on a Claude Opus 4 series model. The older the starting model, the more items accumulate. Find your model below.

**Are you on Claude Opus 4.8, 4.7, 4.6, 4.5 or 4.1?** If your work is agentic, try task budgets, which are in beta. If you have a Priority Tier commitment, plan your capacity without Priority Tier.

**Are you on Claude Opus 4.7, 4.6, 4.5 or 4.1?** Also go through the beta headers that your requests send, and delete those that Claude Opus 5.6 doesn't need. Claude Opus 4.8 users don't have this item.

**Are you on Claude Opus 4.6, 4.5 or 4.1?** Add room for higher token counts. The same text can take more tokens on Claude Opus 5.6 than on these three models, so your limits and estimates need to allow for it.

**Are you on Claude Opus 4.5 or 4.1?** Check the code that reads tool input as well.

The following table shows the same five items by model.

| Item | 4.8 | 4.7 | 4.6 | 4.5 | 4.1 |
|---|---|---|---|---|---|
| Try task budgets (beta) | Yes | Yes | Yes | Yes | Yes |
| Plan without Priority Tier | Yes | Yes | Yes | Yes | Yes |
| Remove unneeded beta headers | No | Yes | Yes | Yes | Yes |
| Allow for more tokens | No | No | Yes | Yes | Yes |
| Check tool input reading | No | No | No | Yes | Yes |